Copying addresses between config files, a developer at a pet-boarding marketplace is tempted to paste the login server's two URLs into every list in the older version that seems related to tokens. One list must not get them.

The marketplace runs self-hosted Claude Managed Agents with workload authorization grants (beta). A grant is a short-lived JWT that identifies an agent, which the server trades at an authorization server for an OAuth access token to an MCP server.

When rolling back an upgrade, keep two values for each authorization server out of the old release's `agent_identity.direct.audiences`:

- its issuer URL
- its token endpoint

If either appears there, an MCP server could offer an agent token to that authorization server as a grant. The developer searches the setting for both values, once per authorization server, and removes any match.